**How do I see what Claude Code actually changed, without leaving the session?**

Run this command:

```
/diff
```

In Claude Code, `/diff` opens an interactive viewer of your uncommitted changes. It presents them as a diff, which is the before-and-after of a change: the lines removed and the lines added, one file at a time. The viewer can also show what each of Claude's turns changed, so you can trace an edit back to the point in the conversation where it happened. Reading this diff tells you more than Claude's summary does, because a short report can sit on top of many modified files.